A university library connects Claude to its catalog search server with an MCP tunnel in Claude Enterprise. The install dates from early on and runs a release older than 3.0.0. The developer wants to tidy up unused certificates and has copied an `openssl` command from a colleague whose team runs a newer install.

For a release before 3.0.0, the route is different: the developer asks the library's Anthropic account team for the fingerprint of the certificate authority (CA), and revokes no certificate until it arrives. The fingerprint is what shows which CA under **Certificates** on the tunnel's page belongs to the install. Holding off matters because revoking a CA that an install still uses makes that install's requests fail immediately, until an Owner adds the CA again or the developer replaces it.